**Why `Authorization` or `Cookie` is missing from an MCP Inspector OAuth request**

If a configured `Authorization` or `Cookie` value does not appear on a discovery, registration or token request from the MCP Inspector, that is intended. Those two, along with framing and content-negotiation headers, are always left out, and any header that the request sets for itself keeps its own value. These exclusions apply to how the Inspector forwards a server's custom `headers` to OAuth endpoints on that server's own origin.